# How to set up Claude Desktop on 3P on one machine

Claude Desktop on third-party (3P) is Claude Desktop running in third-party inference mode. Single-machine setup configures it directly in the app, which suits an evaluation, a pilot, or an organization without MDM.

1. **Install.** Get Claude Desktop from claude.com/download. Skip any device where your organization has already deployed Claude Desktop. On Windows, approve the administrator prompt yourself or have an administrator approve it; otherwise Claude can't run shell commands in tasks.
2. **Launch without an account.** Do not sign in, and do not create an Anthropic account.
3. **Open the configuration window.** Choose **Help → Troubleshooting → Enable Developer Mode**, then **Developer → Configure Third-Party Inference…**. On macOS these menus are in the menu bar. On Windows and Linux (beta), use the application menu ☰ at the top-left of the login screen.
4. **Enter the provider, endpoint and credential values.** Your administrator can supply them, or you can follow the guide for an LLM gateway, Amazon Bedrock, Amazon Bedrock Mantle, Claude Platform on AWS, Google Cloud's Agent Platform, Claude Models on Google Cloud (Anthropic managed), Microsoft Foundry, or the Claude API.
5. **Apply.** Click **Apply Changes**, then **Save & Restart**. After the relaunch, the sign-in screen offers to start in Claude Desktop on 3P with your values.

The settings go into the application's local config file and cover only this device and this user account. Reopen the same window whenever you need to edit them. To go back to standard Claude Desktop, pick the Anthropic sign-in option on the sign-in screen.

Once the setup works, roll it out with your chosen delivery model. On the MDM path, you can export the tested configuration as the profile that you deploy.